**Quick check: I believe Claude's browser tools can right-click an element by its reference, without coordinates. True?**

True. The browser toolset in the Claude Messages API includes a tool named `right_click`, with the input type `BrowserRightClickInput`, and it can be aimed in either of two ways: at a viewport coordinate, or on an element by reference.

A viewport coordinate is a point measured in pixels from the left and top edges of the viewport. An element reference is a string such as "ref_7" returned by an earlier `read_page` or `find` result. References belong to the tab that produced them, and they become stale after navigation or a major re-render.